**Q: Does telling Claude to make a spreadsheet "look professional" change anything, or is that kind of wording wasted?**

Design wording does have an effect, and specific language is the kind to use. When you ask Claude to create a file such as a comparison spreadsheet, phrases like "expert-grade execution" and "surgical precision and craft" act as cues that push Claude toward stronger execution than its default output. Claude Academy's vendor comparison prompt ends with these design standards:

```
This spreadsheet should be extremely well-designed. Think: professional not playful, expert-grade execution, and surgical precision and craft.
```

Add lines like these after you have described the content that you want, such as the costs, terms and features to compare.